To recalculate player ratings, a chess club's agent has to download a few libraries and then read match results from one web service, `api.example.com`. Listing every registry address by hand looked tedious, and opening the whole internet looked excessive.

Claude Managed Agents (beta) covers this with one `networking` value on the cloud environment, the configuration for the agent's sandbox:

```json
{
  "type": "limited",
  "allowed_hosts": ["api.example.com"],
  "allow_package_managers": true
}
```

The `limited` type confines the sandbox to approved hosts. `allowed_hosts` names the results service as a bare hostname, without scheme, port or path. `allow_package_managers` adds the package manager hosts, a list of public registries and code hosts such as `pypi.org` and `github.com` that Anthropic maintains and can change. Access is granted by host, so the sandbox can also send uploads such as `git push` to those code hosts.